**Can the list of destinations be written today?**

A broken-link checker for bloggers must contact whatever sites a post happens to cite. The same company's uptime reporter only ever calls two internal status endpoints. The developer wonders whether both agents should get the same internet access.

For cloud environments in Claude Managed Agents (beta, header `managed-agents-2026-04-01`), which define an agent's sandbox, the `networking` field governs outbound access and has two modes. `limited` confines the sandbox to the hosts in `allowed_hosts`, with extra access when `allow_package_managers` or `allow_mcp_servers` is `true`. `unrestricted` allows full outbound access apart from a general safety blocklist, and it has risks that should be reviewed before use.

The rule is to pick `limited` unless the agent must reach sites that cannot be listed in advance. The uptime reporter therefore gets `limited` with its two hosts, and only the link checker is a candidate for `unrestricted`.